A domain-name registrar uses Claude in two places and would like a single customer list for both. In the website editor, people request any code and receive what Claude writes. At checkout, Claude screens each order and the buyer sees "approved" or "declined."

These two land on opposite sides of the promptable or non-promptable classification. The coding assistant is promptable, since instructions and output are both open-ended. The fraud check limits both: buyers simply make a purchase, and the result is one of two words. That makes it non-promptable.

With Enterprise Frontier Safeguards (EFS) on Claude Platform, the difference sets who each can serve. The coding assistant could serve only eligible end customers, meaning the registrar's customers who are eligible for EFS. The fraud check could serve others too; in that offering, eligibility is required only of end customers who store their own safety data and review their own Safety Cases.